Two conditions must both hold for a binder candidate to survive: a pair of structure predictors must each be confident about the interface, and the pose they produce on refolding the candidate with its target must match the design model. The pool facing this filter is meant to number a few hundred, with lengths from 50 to 120 residues and backbones from no fewer than two generators. Claude is asked to work this way by the design brief in Anthropic's Binder Gauntlet guide.